**`background_tasks` in Claude Code Stop and SubagentStop hooks**

`background_tasks` is the list in which Claude Code's Stop and SubagentStop hooks report background work. Version 2.1.329 (November 19, 2026) changed one of its labels: a Monitor's script was listed as `monitor`, where earlier versions had listed it as `shell`. A hook that looks for Monitor scripts has to match the label used by the installed version.